**Giving Claude live data or the ability to act**

An application built on Claude through Google Cloud's Vertex AI frequently needs two things beyond text generation: access to real-time information and a way to perform actions. A weather lookup is an instance of the first need, and setting a reminder is an instance of the second. The developer meets both by writing Python functions that Claude is able to call whenever more data is required to help the person it is talking to. These functions are called tool functions.